A potter who sells her work online watches every recurring cost. She would like to check how AI assistants treat her shop and whether it has broken links, but first she wants to know the price and whether she can test it free.

With the Website Auditor plugin on the Claude marketplace, auditing her own site takes a Website Auditor subscription, which costs $10/month. Eligible new customers get a free trial lasting 7 days. That trial has a condition: a payment method is required, although nothing is charged until the trial ends.

If she qualifies, she supplies a payment method and pays nothing during those seven days. Should she prefer to hand over no payment details yet, the `get_sample_audit` tool returns a complete sample report without an API key, though it does not audit her shop.